Nothing gets installed on a user's computer when web pages are fetched remotely, and the remote host in this case is page2ai.igorsaevets.com. That address belongs to the hosted server behind Page2AI, a plugin listed in the Claude marketplace that takes the URL of a public web page and produces clean Markdown to use as context for an LLM.